**Why Claude Code ends a turn even though a Stop hook blocked it**

If a turn ends while your `Stop` hook (the hook that runs when the main agent finishes responding) is still blocking, a likely cause is Claude Code's continuation cap. Eight continuations in a row are honored, and the block that follows them is overridden so that the turn finishes. Any tool call by Claude starts the count over. Hooks that need more than 8 consecutive continuations can get a higher cap through `CLAUDE_CODE_STOP_HOOK_BLOCK_CAP`.